Keycloak's URL must use `https` and involve no redirect if a realm there is to accept workload authorization grants from a self-hosted Claude Managed Agents deployment. Keycloak's clock and the clocks of the deployment's servers have to differ by less than 30 seconds. The administrator also obtains two items that describe the deployment before starting: its issuer URL and its key set file.